An online pottery-supply shop is running a trial in which half of its shoppers get glaze advice from Claude Sonnet 5.6 and half from Claude Opus 5.6. Both arms resend a long product guide, and the developer worries that one model might need different code to reuse it.

No model-specific branch is needed. Prompt caching, which lets the Messages API resume from a previously processed prompt prefix, works on all active Claude models in both of its forms. Automatic caching uses one `"cache_control": { "type": "ephemeral" }` field at the top level of the request. Explicit breakpoints put the same field on chosen content blocks. Either form serves both arms of the trial.

Two differences lie elsewhere. Cache prices vary by model, and Amazon Bedrock (`bedrock-runtime`) rejects the top-level field with a 400 error, so only explicit breakpoints work on that platform.